# Onboarding checklist: one `ant` CLI, four kinds of laptop

New teammates arrive with different machines, and each needs to reach a first Claude API response. The route is the same for everyone: register a Claude Console account at https://platform.claude.com/ (or use an existing one), authenticate either by signing in with the `ant` command-line tool or by creating an API key, and send one request through cURL, `ant`, or a small program built on an Anthropic SDK. What varies by machine is how `ant` gets installed.

**Linux or macOS, no package manager preference.** Run the install script:

```bash
curl -fsSL https://platform.claude.com/install/ant.sh | sh
```

**macOS with Homebrew.** Install from Anthropic's tap:

```bash
brew install anthropics/tap/ant
```

**A Go developer who prefers building from source.** The toolchain has to be Go 1.26.11 or later.

```bash
go install github.com/anthropics/anthropic-cli/v2/cmd/ant@latest
```

This writes the executable to `$(go env GOPATH)/bin`. When that folder is missing from `PATH`, append it:

```bash
export PATH="$PATH:$(go env GOPATH)/bin"
```

**Windows.** The CLI can be installed inside Windows Subsystem for Linux (WSL) by running the curl command above from a WSL shell. One condition comes with this setup: a developer who signs in with `ant` inside WSL should run their code inside WSL too, so that the code finds the sign-in.

Before marking a laptop as done, confirm three items:

- [ ] The teammate can sign in to the Claude Console.
- [ ] Either a CLI sign-in or an API key is in place.
- [ ] One request has come back from Claude through cURL, `ant`, or an SDK program.